**Supported models table for fallback credit**

Fallback credit, the Claude beta (`fallback-credit-2026-07-01`) in which a retry redeems a token from a refusal, supports ten models:

| Family | Model IDs |
|---|---|
| Sonnet | `claude-sonnet-5-5`, `claude-sonnet-5-6` |
| Opus | `claude-opus-5`, `claude-opus-5-5`, `claude-opus-5-6` |
| Fable | `claude-fable-5`, `claude-fable-5-1`, `claude-fable-5-2` |
| Mythos | `claude-mythos-5-1`, `claude-mythos-5-2` |

A given token is still valid only for a retry model that is a permitted fallback model for its refusal.